Claude Sonnet 5.6 became available on December 21, 2026. Its status is Active (latest). Retirement is given as an earliest possible date instead of a scheduled one: not sooner than December 21, 2027, exactly one year after the launch. An application that calls `claude-sonnet-5-6` on the Claude API can treat that date as the first point at which retirement could happen, and the actual retirement may come later.